**`role_ids` field of an RBAC Group**

`role_ids` is a field in the example response of the Claude API's Get RBAC Group endpoint. It is an array of RBAC (role-based access control) role IDs, and the ID in the example starts with the prefix `rbac_role_`. The example group lists a single role, as this excerpt shows:

```json
{
  "role_ids": [
    "rbac_role_016J8xVtKpDq3Wy9ZmN2hR4s"
  ]
}
```

The endpoint is `GET /v1/organizations/rbac_groups/{rbac_group_id}`, and it is available to Claude Enterprise organizations only.